Get Skill retrieves a single skill through the Claude Platform Skills API. The method is `GET` and the path is `/v1/skills/{id}`, where `{id}` stands for the skill's ID. For a skill whose ID is `skill_abc123`, the request line reads:

```
GET /v1/skills/skill_abc123
```

Delete Skill shares this path but uses `DELETE`. Retrieving one version of the skill is a different operation, Get Version, at `GET /v1/skills/{id}/versions/{version}`.